`mcp.groundcover.com` is the address reached by a connector that is offered through the Claude plugin marketplace on claude.com. That connector is named groundcover, and it is packaged alongside two components, one called `discovery` and one called `gcql-advanced`. All three appear under "What’s included" for the groundcover plugin, which is meant for investigating production issues with authorized groundcover observability data and for composing advanced gcQL queries.